**Our secrets are all named with the prefix from `secret_store.prefix`. For the agent token signing key in self-hosted Claude Managed Agents, do I give the full name, and can I keep a local PEM as a fallback?**

Leave the prefix off: `agent_identity.key_secret` takes the name of the secret that holds the PEM private key without `secret_store.prefix`. A fallback isn't possible, because the server takes its signing key from exactly one place. The alternatives are `agent_identity.key_file`, the path of a PEM private key, or `agent_identity.kms_key`. For KMS, `kms_key.provider` is `aws_kms` or `gcp_kms`, and `kms_key.key` is then required. It holds the key's ARN on `aws_kms`, or the resource name of one key version on `gcp_kms`.